**Assistant response text in Claude for M365 collector data**

Assistant response text, meaning what Claude writes back to the user, is not part of a session reconstructed from Claude for M365 OpenTelemetry spans in the standard custom collector setups. Those setups do include prompt text, tool inputs and outputs, and document URLs from Excel, PowerPoint, Word, and Outlook. A collector delivered through an administrator-managed settings document, such as the one Claude for Government delivers, is handled differently: there the add-in includes only the content categories the administrator selected.